**The MCP server I'm connecting wants a redirect URI registered ahead of time, but I can't tell which port Claude Code will use. What do I register?**

You can't predict it by default, because Claude Code chooses a random available port for the OAuth callback, the local address your browser returns to after login. Pin the port with the `--callback-port` flag of `claude mcp add`, and make it match a pre-registered redirect URI shaped like `http://localhost:PORT/callback`. For a registered URI of `http://localhost:8080/callback`:

```bash
claude mcp add --transport http \
  --callback-port 8080 \
  my-server https://mcp.example.com/mcp
```

The flag applies only to HTTP and SSE transports. Claude Code v2.1.229 sent a `127.0.0.1` form of the URI instead, which could cause a redirect URI mismatch; v2.1.231 restored `localhost`.